# How a Claude Code project uses your plan

A project in Claude Code (public beta on Pro, Max, Ultra, Team, and Enterprise plans) is a single conversation in which Claude hands tasks to parallel threads. This arrangement consumes more than one session does, so usage limits arrive sooner. The effect is especially noticeable on a Pro plan.

Three things draw on the plan. The first is running threads: every thread is a full session, and several can be active at the same time. The second is the project conversation, where Claude spends its own tokens reading thread reports and deciding on the next step. The third is threads that watch a pull request. Such a thread can be idle, but a CI failure or a new review comment on its pull request wakes it, and it uses the plan again. To end this, open the thread and ask it to stop watching the pull request.

A project with nothing happening doesn't use the plan until something wakes it. Scheduled tasks, watched pull requests, and threads that are waiting on a usage limit are examples of such triggers.

The last of those follows from how threads handle limits. A thread that stops at the plan's limit waits. By default it picks its work up again when the limit resets, with no action from you, and that work is charged to the next usage window. The **Continue threads automatically when usage limits reset** setting in **Project settings > General** controls this behavior. When the plan's included usage isn't enough, you can add usage credits to your subscription.